**Q: I'm new to this. What do I put in the two curly-brace slots when adding a workspace to a telemetry destination in the Claude API?**

The beta endpoint Add a Telemetry Destination Workspace has two path parameters, and both are strings:

```
POST /v1/organizations/telemetry_destinations/{destination_id}/workspaces/{workspace_id}
```

- `destination_id` is the ID of the telemetry destination whose workspace list you are changing. It looks like `tdst_...`.
- `workspace_id` is the ID of the workspace you want to add. It looks like `wrkspc_...`.

The prefixes help you catch a swap: the `tdst_` value comes right after `telemetry_destinations/`, and the `wrkspc_` value comes last, after `workspaces/`. Replace each placeholder, braces included, with the real ID.